**An abstract that matches the paper word for word**

A team summarizing research papers through the Claude API notices that some sentences in the output are identical to sentences in the papers, with no quotation marks around them. Claude Fable 5.1 shows this behavior more often than Claude Fable 5 does. The remedy goes in the system prompt. Write out a sample request, follow it with a response that handles the borrowed wording properly, and finish with one sentence stating why that response is right. Together, these three pieces form the single worked example that addresses unmarked quotation.